An integrations lead at an accounting software company counts 120 endpoints in the product's API. Her first plan is to expose each one to Claude as its own tool.

The `build-mcp-server` skill in Anthropic's mcp-server-dev plugin advises otherwise. When an MCP server wraps 50+ endpoints, it says not to register them all, and it uses the search + execute pattern instead. The server exposes just two tools. `search_actions` finds actions that match an intent, and `execute_action` runs one by its ID. Both work from a catalog in which each action has an `id`, a `description` and a `paramSchema`:

```typescript
const CATALOG = loadActionCatalog(); // { id, description, paramSchema }[]
```

Under this design, her 120 endpoints become 120 catalog entries rather than 120 tools. The model discovers what is possible through `search_actions` and then passes the chosen ID and parameters to `execute_action`.